A courier company's dispatch agent sits behind a proxy that sometimes cuts long connections, leaving half an answer on the dispatcher's screen. The agent runs on Claude API message threads (beta, header `message-threads-2026-08-12`). A create request stores the conversation, and each continue request sends only the new messages.

When a continue request's stream ends without a `message_stop` event, recovery has two stages:

1. Send the same continue request again.
2. If that retry returns `thread_already_continued` or `thread_continue_in_flight`, replay the full conversation in a new create request with `"thread": {"type": "create"}`, `system` and `tools`.

The SDK thread helper doesn't retry the continue request after a dropped stream. One exception applies to these steps: after a dropped stream with a strict tool or a JSON output format, don't continue at all. Start a new thread that leaves out the response and ends with your last message.